**Q: Nothing big is failing in my Claude app's eval anymore, just lots of little things. My instinct is to write a heftier prompt change so the score visibly moves. Good plan?**

Hold off. If no single failure behavior loses enough score to clear the noise floor (how much the score varies between runs of unchanged code), the hill-climbing loop has stalled, and it should be treated as a stall. Inflating the change doesn't help, because a fix can gain only what the cases showing its behavior currently lose.

Categorize the failures right away instead. In the same round's status message, offer the user more reps (repeat runs per case) or more cases, which is what lowers the floor. Ask before changing the eval set or the budget.